A backend developer on Linux asks Claude Code to start his web app's development server and then test an endpoint with a second command. The server starts, yet the second command can't connect to it, and he spends a while suspecting the port number.

The explanation lies in Claude Code's sandbox on Linux: a server is reachable only from the command that started it. A request sent from a separate command therefore doesn't reach that server, and the test has to come from the same command that launched it.

Claude Code 2.1.326 (November 16, 2026) improved the sandbox instructions that Claude receives on Linux so that they explain this limit. The change was to what Claude is told, and it was reported for Linux. The developer can run `claude --version` to see whether his installation is 2.1.326 or an earlier version.